Motion blur and shake survive an upscale in QuickDesign. The QuickDesign skill in the claude-plugins-community repository warns that pre-existing motion artifacts carry over into the upscaled video, because the operation changes resolution and nothing else. Anyone hoping to steady or deblur footage will therefore, by the skill's account, get no help from `topaz-video-upscale`, the Topaz video upscaling model.